Revoking full access to the computer from an installed Claude artifact app has limits. Changes already made stay, programs that separated themselves from the app aren't stopped though its other programs are, and the app may close or reload, so work should be saved beforehand. The control is reached from the title bar menu on Windows (Alt+Space or right-click), from the app's name in the macOS menu bar while it's open, or from File > Apps in Claude Desktop with the app open. In the beta Install as app feature it is labeled "Permissions," in the menu that also holds "Report Artifact" when that's available.